A quote-first instruction is a way to ground a Claude response in a long document. The prompt asks Claude to begin by quoting the parts of the document that are relevant, and only afterward to carry out the task itself. For current Claude models, which include Claude 4.6 and later models and Claude Haiku 4.5, this step helps direct attention to the content that matters so the rest of the document can be ignored. It is one of the techniques for long context prompting, where inputs reach 20k+ tokens.